**The two timestamps on a `compliance_local_session` object**

A `compliance_local_session` object in the Compliance API describes a session that a Claude Enterprise user ran on their own machine. The API models it as the series of Claude API inference calls that the client made, and each call expires under retention separately. Its `created_at` holds the UTC time of the earliest retained call, so the value moves forward as old calls age out. Its `updated_at` holds the UTC time of the latest call and is unaffected by that expiry. When no call remains, the session is no longer returned.